On an unlisted network, a Claude Enterprise user isn't restricted in Claude in Slack, Claude Academy, or Claude Design, and artifacts that a user shared outside the organization are exempt as well. The organization becomes unreachable elsewhere: in the browser, desktop, and mobile versions of Claude, in Cowork, Remote Tools, the Office add-ins, and Claude in Chrome, and in Claude Code signed in with a Claude account. Connectors and other artifacts in those apps go with them. This split marks the coverage of the Claude Enterprise IP allowlist, a beta feature that limits access to listed IP ranges.